Freelancer Bao juggles three client projects in three Claude Code windows and has twice typed a request into the wrong one. Printing the whole path at the bottom of each window would be too long, and he only needs the folder's name.

A status line script, which receives JSON from Claude Code on stdin and has its output displayed in the bottom bar, can read `workspace.current_dir` and keep the last path segment. In Bash, parameter expansion does the trimming:

```bash
input=$(cat)
DIR=$(echo "$input" | jq -r '.workspace.current_dir')
echo "📁 ${DIR##*/}"
```

Python uses `os.path.basename` on the parsed `data`:

```python
directory = os.path.basename(data['workspace']['current_dir'])
```

Node.js uses the `path` module:

```javascript
const path = require('path');
const dir = path.basename(data.workspace.current_dir);
```

For a working directory of `/home/bao/clients/bakery-site`, each version yields `bakery-site`.